`queued_to_running` is a status value on `AgentToolOutput`, the output type of the Agent tool in the Claude Agent SDK for TypeScript. Version 0.2.75 added it. The status is returned when an Agent call with `resume` targets an agent that is still running, meaning a call of this form:

```ts
Agent({resume})
```